A developer who wants a chart or screenshot from a remote Model Context Protocol (MCP) tool to reach both Claude and the application needs one specific version of the MCP connector (beta) in the Messages API. Each image is passed to Claude and included in the response, unless the API omits it. The version is selected in the `anthropic-beta` HTTP header: send `mcp-client-2026-11-21`, and send no other `mcp-client` header with it, because that combination returns a 400 error.